Lena, a developer at a logistics startup, has built an MCP integration that gives Claude access to her company's shipment tools. The connection works, yet having the tools available has not given her a dependable process for using them. She asks what could sit on top of the tool access.

Anthropic's "Complete Guide to Building Skills for Claude" points MCP builders to skills, which are sets of instructions packaged as simple folders that teach Claude specific tasks or workflows. The guide says that for people building MCP integrations, skills add another layer, "helping turn raw tool access into reliable, optimized workflows." The integration supplies the tools, and the skill supplies instructions for the workflow. Lena would keep her integration and write a skill describing the shipment process. The guide directs readers in her position to its "Skills + MCP" section and category 3.